**One Anthropic organization, three ways to mark a key**

Linking a key to your Anthropic organization is done differently in each cloud, so a habit from one provider doesn't carry over when you set up customer-managed encryption keys (CMEK) on another. On Azure Key Vault the marker must sit on the current version of the key and is called the organization tag. Google Cloud KMS wants the organization ID in lowercase inside an organization label. AWS KMS puts the organization UUID, stripped of `org_`, in a key policy condition named `org_uuid`. Getting the marker wrong causes a failed verification.